**`/goal`, `/code-review`, `Stop` hooks and other completion checks in Claude Code**

`/goal` and `/code-review` are non-deterministic ways of judging when a Claude Code task is done, and so is asking Claude for evidence; in each, Claude decides. A `Stop` hook is deterministic, meaning the user configures it and the outcome isn't left to the model. Tests, a typecheck and CI are the other deterministic ways to settle whether the work is finished.